**Q: I just added a provider to `allowedProviders` in the admin console. Will Claude Code reject developers whose cached list is still the old one?**

Not necessarily straight away. On a launch with cached server-managed settings, Claude Code applies the cache and fetches fresh settings in the background. If the session's provider isn't on the cached `allowedProviders` list, Claude Code can wait for that fetch and check again before it refuses.

The risk is a failed fetch: in that case the session is refused. A list set on the machine also matters, because in Claude Code v2.1.285 or later it combines with the server-managed list.